# Security review questions about the Claude apps gateway

These answers cover a Claude apps gateway, the service an organization runs between Claude Code CLI users and its model upstreams.

**Does the gateway forward telemetry to Anthropic?**
No. OpenTelemetry Protocol (OTLP) metrics, along with logs and traces if you opt in to them, go from the CLI through the gateway to a collector you run.

**Where does the audit log go?**
The gateway writes it to stderr, and your aggregator collects it from there. The gateway never sends it to Anthropic.

**Do the settings we push to developers stay internal?**
Not always. Managed settings travel from your gateway YAML to the CLI, but Claude Code sends some of them to the model. Permission rules, auto mode settings, and the instructions in the `claudeMd` key are examples. If your prompts reach Anthropic, these settings can too.

**What sharing or retention terms apply on Google Cloud's Agent Platform and Amazon Bedrock?**
Some Claude models on Agent Platform require you to turn on sharing prompts and responses with Anthropic. On both platforms, Covered Models, such as Claude Fable and Mythos models, require at least 30 days of data retention by default.

**Does the gateway pick up security fixes automatically?**
No. You pin the gateway's version in your own image. A fix in a new Claude Code release reaches your deployment only after you update that pin and redeploy. Patch the gateway on the cadence you use for other services that hold production credentials.